"Does it only check the address when someone signs in?" Marta, a network engineer at a publishing house, asks this while reviewing a plan to limit Claude to company networks. She is picturing an editor who signs in at the office, closes the laptop, and carries on from a café.

With IP allowlisting, a feature of Claude Enterprise plans only, Anthropic validates the source IP address of every authenticated request against the allowlist configured for the organization. An allowlist here is the set of IP addresses approved to reach Claude. Any request from an address that hasn't been added is blocked. The editor's office requests pass because the office range is listed, while requests from the café are denied unless they arrive through an allowlisted address, such as a company VPN exit point on the list.